**Q: All these bracketed tags clutter the AI impact assessment. Surely the claude-for-legal skill lets Claude merge them into one or drop them from the final draft?**

It does not. The `aia-generation` skill in Anthropic's `ai-governance-legal` plugin says "Never strip or collapse the tags." Citations retrieved by a tool keep their source tag: `[Westlaw]`, `[EUR-Lex]`, `[regulator site]` or the MCP tool name. Web-search citations remain `[web search — verify]`, and citations that the user supplied remain `[user provided]`. Model-knowledge citations carry `[settled]`, `[verify]` or `[verify-pinpoint]`. The skill's reasoning is that the tiering surfaces the real verification work, because "a reader who verifies everything verifies nothing."